# Decision guide: tuning retries for a Zoom Meeting SDK bot on Linux

The partner-built Zoom plugin in the anthropics/knowledge-work-plugins repository includes a guide to Linux Meeting SDK bots, which join Zoom meetings as visible participants. Four parameters control how persistent such a bot is. Two govern attempts to get into the meeting, and two govern reconnection after a mid-meeting network failure.

| Parameter | Default | Recommended range |
|---|---|---|
| `join_retry_attempts` | 5 | 3-10 |
| `join_retry_interval_ms` | 60000 (1min) | 30s-5min |
| `reconnect_max_attempts` | 3 | 2-5 |
| `reconnect_base_delay_ms` | 2000 (2s) | 1s-5s |

**Is the meeting high-priority, or is the owner often late?** Raise `join_retry_attempts`. The owner is the Zoom user on whose behalf the bot joins. Lower the value for testing or for short-lived meetings.

**Does the meeting have a long pre-join buffer?** Lengthen `join_retry_interval_ms`. Shorten it when you need to detect failure faster.

**Is the network unstable, or is the meeting critical?** Allow more reconnections through `reconnect_max_attempts`. For batch processing or cost-sensitive work, the guide advises fewer.

**Is network latency high, as on international connections?** Increase `reconnect_base_delay_ms`. On a local network with low latency, decrease it.

The two attempt counts respond mostly to how important the meeting is and how likely trouble is, whether a late owner or an unreliable network. The two timing values respond to different conditions: the join interval to the pre-join buffer and the need for quick failure detection, and the reconnect delay to latency.